Preserved thinking is the Messages API check that returns an error when the context before a thinking block (Claude's encrypted reasoning) has been edited. Its account rules cover four kinds of account: Claude Platform organizations, Amazon Bedrock accounts, Google Cloud Vertex AI projects, and Microsoft Foundry projects. In each, the check applies to all accounts on Claude Fable 5.2 and Claude Mythos 5.2. On Claude Fable 5.1, Claude Opus 5.5, Claude Sonnet 5.5, and Claude Haiku 5.5, it applies only to those created on or after August 31, 2026 (00:00 UTC).